The beta header `managed-agents-2026-04-01` must accompany requests that use async tools in Claude Managed Agents. Async tools let an agent stay responsive while its tool calls run, and the feature has beta status on each of its three platforms: the Claude API, Claude Platform on AWS, and Claude Models on Google Cloud (Anthropic managed). A beta header gives access to experimental features before they become part of the standard API.